**What problems was Notion trying to solve with Claude? I'm new to this and assumed it was just about better search.**

Search was only the first of two challenges that Anthropic's Notion case study describes. Notion users generate a great deal of knowledge, including meeting notes, project docs, process guides and product specs, and the first task was making all of it findable. The second challenge emerged as AI agents became able to produce real work. Most agent interactions are one-to-one: a single person works with a single agent on a single machine. That arrangement gives no visibility into what agents produce, has no approval workflows, and leaves colleagues no way to step in and iterate together.